The release name passed to `helm install` for a Claude Enterprise MCP tunnel must include `mcp-tunnel`. The command below installs the chart by version and digest and, if that succeeds, checks the rollout. When a script supplies `<chart-digest>`, make it halt on an empty value, since Helm would otherwise install whichever chart the registry serves.

```bash
helm install mcp-tunnel \
  oci://us-docker.pkg.dev/anthropic-public-registry/charts/tunnel:<chart-version>@<chart-digest> \
  -n mcp-tunnel \
  -f values.yaml &&
  kubectl -n mcp-tunnel rollout status deployment/mcp-tunnel
```